# Worked example: one bucket failure from start to finish

An organization on the Claude API uses a customer-owned storage bucket for Sealed Safety Data and subscribes to storage events through organization webhooks (beta). The days below illustrate a typical sequence.

**Monday afternoon.** An engineer adds a lifecycle rule to the bucket. No event fires, because only Anthropic's once-a-day check starts storage events. A day or more can separate a change from its notification.

**Tuesday morning.** The check fails, and `external_storage.failed` arrives roughly 15 minutes later. The on-call engineer gets the bucket from the Admin API and sees `status.healthy` set to `false`. She tells the Anthropic account team right away, since Sealed Safety Data that doesn't get to the bucket might be lost. Writes look normal, so she makes no change yet.

**Wednesday morning.** About a day after `status.last_checked_at`, she reads the bucket again and it is still `false`. No second failure event has come, as expected while a bucket keeps failing, and the same failure needs no second report. She returns to the repair step. Because writes succeed, she searches for an altered setting, finds the lifecycle rule, and removes it.

**Wednesday, minutes later.** The status hasn't changed. The request returns the verdict and time of the latest check that reached a result; it doesn't test the bucket, so `false` usually persists until another check passes.

**Thursday morning.** A passing check normally sends `external_storage.recovered` within minutes, but she doesn't depend on it, because it might not arrive. She gets the bucket and finds `status.healthy` is `true`. Her last step is to tell the account team, who can then confirm whether Anthropic needs to recover data from the failure period.